`with ... as stream:`, `for event in stream:` and `match event.type:` nest in that order when the Python SDK reads a Claude Managed Agents (beta) session during dynamic workflow runs. The task is sent inside the `with` block, ahead of the `for`. An event type without a `case` is passed over; `workflow_run.error` is one, and it is not the end of a run.

```python
open_runs: set[str] = set()
with client.beta.sessions.events.stream(session.id) as stream:
    client.beta.sessions.events.send(
        session.id,
        events=[{"type": "user.message", "content": [{"type": "text", "text": task}]}],
    )
    for event in stream:
        match event.type:
            case "workflow_run.created":
                open_runs.add(event.workflow_run_id)
            case "workflow_run.status_ended":
                open_runs.discard(event.workflow_run_id)
```

Branches for tool calls, idles and termination follow.